Rafael inherited a PHP invoicing tool from a departed colleague and bumped the Anthropic PHP SDK (anthropic-sdk-php) from 0.4.0 to a newer release. Code that read properties off the SDK's objects stopped working, and so did code that used a special marker for values left unset.

He crossed version 0.5.0, released on 2026-01-30, which carried two breaking changes. First, the special flag type `omittable` was replaced with plain `null`. Second, all class properties switched to camel casing, the style in which words are joined and each later word starts with a capital letter. The repair has two passes. Rafael replaces each use of the `omittable` flag with `null`, then renames every SDK class property that his code reads or sets to its camel-cased form.